Anyone can spot the slide that a sales director added at the last minute: the font is slightly off, the colors clash, and the numbers were retyped from earlier slides. She has a quarterly review coming and one more slide to insert.

Claude for PowerPoint handles this insertion well, since it builds from the deck that already exists. When she asks it in the built-in chat to add a slide, Claude can pull data from the existing slides, such as growth figures, and organize the content into a structured format. The new slide takes its fonts, colors, and spacing from the rest of the deck, so it fits the flow of the presentation and she has no restyling to do afterward.